Noor wants to rehearse a directory refresh somewhere harmless. Her media group has several Claude organizations under one parent, one per subsidiary plus a sandbox, and she plans to try it in the sandbox so that the newsroom's organization stays untouched.

The plan won't isolate anything if those organizations use SCIM provisioning, the Claude Enterprise plan feature that syncs members and groups from an identity provider. Resyncing cascades to child organizations. When multiple organizations with SCIM provisioning sit under the same parent organization, resyncing one triggers resyncing in the others, and this includes sandbox organizations that share the same parent. A resync started in Noor's sandbox would therefore set off resyncs in the subsidiaries' SCIM-provisioned organizations too, and a resync in a subsidiary would reach the sandbox. She should treat any manual resync as affecting all of them.